**A deck and a workbook in a required format**

Imagine a request for a presentation plus a supporting workbook with several sheets and formulas that go beyond the trivial, both in a set layout. Claude Opus 5 can handle each part, building complex multisheet spreadsheets and organizing slides into a well-structured deck. It can also work with such spreadsheets, not only create them. The required look must come from the prompt, which is where any particular styles or templates should be supplied.